**`~~conversation intelligence` connector: included server and alternative**

`~~conversation intelligence` is the placeholder for the Conversation intelligence connector category in the Common Room plugin, which is partner-built and lives in the anthropics/knowledge-work-plugins GitHub repository. Plugin files use it to mean whatever tool the user connects in that category. Zoom (via MCP) is the included server, and Gong is listed as another option.